If the SDK client fails to obtain your role's credentials while calling Claude Managed Agents on Amazon Bedrock (beta), begin by upgrading the SDK to its latest version. Should the problem remain, place your profile's credentials directly in the shell, where they outrank `AWS_PROFILE`. They expire, and each expiry means loading them again and restarting the program. AWS CLI version 2 performs the load, with `my-profile` standing for your own profile name:

```bash
eval "$(aws configure export-credentials --profile my-profile --format env)"
```